`anthropic-beta: platform-efs-attestation-2026-11-05` must accompany a Claude API user profile update that marks a customer as eligible for zero data retention (ZDR), with no `user-profiles-` beta beside it. Without it the update returns `400`, and retrieving the mark later needs it too. The SDK and CLI add this beta for eligibility list requests, but for the update you pass it yourself, as in Python:

```python
client = anthropic.Anthropic()

profile = client.beta.user_profiles.update(
    "uprof_011CZkZCu8hGbp5mYRQgUmz9",
    policy_attestations={
        "efs_edc_20261119": {
            "type": "list",
            "eligibility_list_id": "elst_011CZkZEw1jJdr7oATSiWoB2",
        },
    },
    betas=["platform-efs-attestation-2026-11-05"],
)
```